**Choosing between an error and dropped blocks on a prefix mismatch**

*I've run agents on the Claude API for a while and am now on Claude Fable 5.1. Can I control how the API treats a thinking block once something earlier in the conversation has changed?*

Yes. Such a block fails the prefix check, which requires the system prompt, tool list and earlier messages ahead of it to be unchanged. The setting `thinking.block_binding.prefix_mismatch_behavior` decides what follows, and it needs the beta header `thinking-binding-controls-2026-08-01`.

- `"error"`: the request is rejected with a 400 error.
- `"drop_block"`: the invalid thinking blocks are dropped by the API.

Pick `"error"` when you want the mismatch to stop the request, and `"drop_block"` when you want the API to discard the affected blocks instead.